**I've done Estonian VAT returns for years. My understanding is that the Arfiti Estonia plugin only gives you a CSV for the monthly return. Correct?**

No, the CSV is one of two formats. According to its listing in the Claude plugin marketplace, Arfiti Estonia, the Estonia country pack for the Arfiti ERP, covers the monthly VAT return as a KMD2 CSV and also as XSD-validated XML, meaning XML checked against a schema definition, with the KMD INF annex. The listing puts two further items under the VAT return. The first is a pre-close validation gate, and the second is the EC Sales List.